Endpoints, parameters and behavior can all change for a developer who adds Claude accounts as a login option today, and the feature might not suit production use. The reason is its release status: Sign in with Claude is prerelease software, which Anthropic classifies as a Beta Service. Two sets of terms cover it, namely the Service Specific Terms and the developer's own agreement with Anthropic, of which the Commercial Terms of Service is one example.